**Q: Most turns in my assistant are easy, then one hard question shows up. Any way to vary how hard Claude works per turn and keep prompt caching intact?**

Yes, the feature is per-message effort. Effort controls how many tokens Claude spends, and Claude Fable 5.2, Claude Mythos 5.2 and Claude Opus 5.6 let you change it mid-conversation by supplying a per-message `output_config`. Changing the level this way preserves the prompt cache, so you can run the easy turns at a lower level and raise it when the hard question arrives.

One condition applies: per-message effort is available only on supported platforms. Confirm that the platform you use to reach the model supports it before designing your turn logic around it.